**Q: I came across a Claude Code plugin called Ralph Loop. What is it, and where does it live?**

Ralph Loop is a plugin that implements the Ralph Wiggum technique in Claude Code. The technique sets up iterative, self-referential AI development loops. "Iterative" means the agent goes over the same task repeatedly, and "self-referential" means each pass builds on the work the agent left in files during earlier passes. You can find it at `plugins/ralph-loop` in Anthropic's `claude-plugins-official` GitHub repository. That repository's `/plugins` folder holds internal plugins developed and maintained by Anthropic. The plugin's README describes its purpose as an "Implementation of the Ralph Wiggum technique for iterative, self-referential AI development loops in Claude Code."